**Q: Is there something I can plug into Claude to get stock market data?**

Yes. The Alpha Vantage MCP Server is listed in the Claude marketplace on claude.com, at https://claude.com/marketplace/plugins/alpha-vantage, and the listing has an "Add to Claude" link for adding it. The server supplies stock market data for quantitative finance workflows. Its coverage includes stocks, options, company fundamentals, earnings, SEC filings, indices, news, exchange rates, commodities and other trading signals. That range reaches past share prices into regulatory filings, currencies and raw materials.